# Reading session status when async tools are on

Claude Managed Agents (beta, header `managed-agents-2026-04-01`) offers async tools, a setting chosen when a session is created. The agent makes tool calls from short scripts that it writes, and it keeps working while those calls run. This changes what two status signals tell a client.

## `requires_action`

A session goes idle with `requires_action` when a call waits on the client and nothing else runs. Clients written without async tools often treat this state as a locked door that opens only after every call is answered. With async tools, that assumption fails. A thread can go back to `running` after the client answers only some of the calls, and it can also do so with no input from the client.

Nor is `requires_action` a reason to queue user input. A client that receives a message from its user while calls are open sends the message at once.

## `running`

Session runtime accrues for as long as the session is `running`, and `running` doesn't imply that the model is producing anything. An agent that does nothing except wait for one of its scripts, or for a call that the server runs, still accrues runtime.

A call that waits on the client is the contrasting case. Once nothing else is running and the session has gone idle, that wait adds no runtime.

The `running` state can also outlast the agent's turn. When a model refusal or an error stops the agent, its scripts can stay open. Runtime then accrues for as long as those scripts work, and it can accrue even during a period in which the server has paused them.